**Q: Demand letters in Claude for Legal are handled by a single drafting command, aren't they?**

No, there are three. The litigation-legal plugin in Anthropic's Claude for Legal repository splits demand work this way:

- `/litigation-legal:demand-intake` gathers context before drafting: the parties, the facts and the leverage.
- `/litigation-legal:demand-draft` drafts the demand letter, with an FRE 408 gate (FRE stands for Federal Rules of Evidence) and .docx output.
- `/litigation-legal:demand-received` triages an inbound demand, setting out options and running a portfolio cross-check.

The first two serve a letter you are preparing, and the third serves one that arrives from someone else. A drafted letter still needs attorney review, since Claude for Legal outputs are not legal advice.